**Porting Claude Tag SDK code between languages**

Moving code that manages Claude Tag in Slack from one SDK language to another changes how the client path is written, while its order stays beta, organization, Claude Tag. Java and Rust chain method calls: `client.beta().organization().claudeTag()` and `client.beta().organization().claude_tag()` respectively. Go and C# capitalize the segments, as in `client.Beta.Organization.ClaudeTag`. PHP uses arrows in `$client->beta->organization->claudeTag`, and TypeScript writes `client.beta.organization.claudeTag`. All are spellings of `client.beta.organization.claude_tag`, the namespace of the beta, Claude Enterprise-only Claude Tag API.